**Reading the scope of a Claude Platform feature: model, platform and SDK**

A feature announcement for the Claude API usually carries a scope, and three cases show how widely that scope varies.

Structured outputs, which guarantee that a response conforms to a schema, were limited by both model and platform. Claude Haiku 4.5 gained support on December 4, 2025. On January 29, 2026 the feature left beta on the Claude API for Claude Sonnet 4.5, Claude Opus 4.5 and Claude Haiku 4.5, with expanded schema support and improved grammar compilation latency. On Amazon Bedrock and Microsoft Foundry it remained in beta on that date. The same release removed the need for a beta header and moved `output_format` to `output_config.format`, while existing beta users could keep sending the header for a transition period.

Fine-grained tool streaming had the broadest scope: as of February 5, 2026 it needed no beta header on any model or platform. On February 17 the code execution tool, web fetch tool, memory tool and tool use examples also dropped their beta headers, and the web search tool was listed as available without one.

Compaction, which manages conversation context through summarization, came in two forms with different boundaries. The client-side form was tied to SDK languages: it was added to the Python and TypeScript SDKs on November 24, 2025 and operates when a program uses `tool_runner`. The server-side compaction API was tied to a model, launching in beta on February 5, 2026 for Claude Opus 4.6 to permit effectively infinite conversations.